**Is there a hook for running my code around every Claude SDK call?**

*I'd rather not wrap each call site by hand.*

SDK middleware is that hook. It lets you run your own code at two points: before the SDK sends each request, and after the response arrives. Client-side fallback, a beta feature for the Messages API, is built on this mechanism: after a refusal, it sends the original request to the next model in your list. In the Python SDK, it's set once on the client:

```python
from anthropic import Anthropic, BetaRefusalFallbackMiddleware

client = Anthropic(
    middleware=[BetaRefusalFallbackMiddleware([{"model": "claude-opus-4-8"}])],
)
```

This fallback middleware handles calls to the SDK's beta Messages methods, such as `client.beta.messages.create`.